`view` is an optional query parameter on the Claude API's beta memory endpoints, such as Retrieve a Memory. Its type is `BetaManagedAgentsMemoryView`. The parameter decides whether a `memory` or `memory_version` in the response includes its `content`. A memory is a text document at a path inside a memory store. With the value `full` the content is included, and with the value `basic` the `content` of a memory comes back as `null`.